**Notifications and detection for customer-managed keys on Claude Platform**

Whether Anthropic tells an organization about a key problem depends on what caused the problem. The key in question is a customer-managed key (CMEK): one the organization keeps in its own key management service and attaches to a workspace so that Anthropic encrypts the workspace's data with it. Enterprise Frontier Safeguards, one route to CMEK, is in beta.

When the key is revoked or disabled, Anthropic usually sends an email. The recipient varies by platform.

| Where the organization runs | Usual recipient |
| --- | --- |
| Claude Platform | Members who can manage encryption keys |
| Claude Platform on AWS | The person who completed the organization's setup |
| Claude Models on Google Cloud (Anthropic managed) | The person who completed the organization's setup |

The word "usually" applies to every row, so the email is not guaranteed.

When the key is intact but the key management service can't be reached, no one is notified. The organization learns of the outage from its own monitoring or from failing requests.

Timing complicates detection in both cases. After a revocation or disablement of a key that has taken effect, requests may succeed for up to an hour before they fail. An unreachable key management service has the same window: up to an hour of possible success, followed by failures on requests to the workspace. Healthy traffic during that hour doesn't show that the key is healthy.

The two causes also call for different remedies. A revoked or disabled key has to be re-enabled, or Anthropic's access to it restored. An outage ends when the organization restores access to the key management service itself.